Weeks after a podcast studio's show-notes generator finished with its episode transcripts, the developer lists his uploads and finds every one still there. He had assumed that an upload disappeared once Claude answered the request that used it.

This is how the Files API works. It follows a create-once, use-many-times approach: a file is stored so that later Messages API requests can refer to its `file_id`. Files are retained until they are explicitly deleted or they reach their configured expiration, and the Files API is not eligible for zero data retention (ZDR).

To clear finished transcripts, he adds a cleanup step that lists his files and deletes those for published episodes. Listing and deleting are both free. File-related calls are limited to approximately 500 requests per minute, so the first large sweep is paced accordingly. Cleanup also keeps the organization under its 1 TB storage limit.